**`max_turns` / `maxTurns`**

`max_turns` / `maxTurns` is the Claude Agent SDK option (Python and TypeScript) that caps the number of turns, meaning passes through the agent loop. The value should count every turn with tool calls plus one for the final text-only response. A task with three tool-calling turns therefore needs a value of four:

```
max_turns=4
```

Without that extra turn, the run ends with a `ResultMessage` of subtype `error_max_turns` and delivers no final response.